**Working with existing plugin marketplaces from TypeScript**

An organization's plugin marketplaces can be browsed, fetched and edited with the Anthropic TypeScript SDK, but the SDK has no method for creating or deleting one. Browsing uses GET /v1/organizations/plugin_marketplaces and yields a `PluginMarketplacesPageCursor`. One marketplace sits at /v1/organizations/plugin_marketplaces/{marketplace_id}, where a GET to read it and a POST to edit it each yield a `PluginMarketplace`. These operations are `list`, `retrieve` and `update` on `client.organization.pluginMarketplaces`.

```ts
const marketplaces = await client.organization.pluginMarketplaces.list({ ...params });
const marketplace = await client.organization.pluginMarketplaces.retrieve(marketplaceID, { ...params });
const edited = await client.organization.pluginMarketplaces.update(marketplaceID, { ...params });
```